**Three keys that can't create a federation issuer in Terraform**

Admin API keys, workspace-scoped Developer API keys and organization-scoped personal or service account keys all fall short when the Anthropic Terraform provider manages a federation issuer on the Claude API. The same goes for federation rules, federation rule workspaces, service accounts and workspace service accounts. Their endpoints want a token with the `org:admin` scope, from a federation profile or a login. Some work still belongs in the Claude Console with that token in hand, for example managing a rule that grants the scope itself.